**Which parts of PagerDuty have both a browse tool and a manage tool in the Claude connector?**

Seven areas come as pairs in the tool list of the PagerDuty connector for Claude, each with one tool whose name starts with `browse_` and one whose name starts with `manage_`:

- Incidents: `browse_incidents` and `manage_incidents`
- Services: `browse_services` and `manage_services`
- Schedules: `browse_schedules` and `manage_schedules`
- Teams: `browse_teams` and `manage_teams`
- Event orchestrations: `browse_event_orchestrations` and `manage_event_orchestrations`
- Alert grouping: `browse_alert_grouping` and `manage_alert_grouping`
- Status pages: `browse_status_pages` and `manage_status_pages`

Together these pairs account for fourteen of the eighteen tools that the Claude marketplace listing shows.